**Why auto-update passes over newer releases of a dependency**

A plugin dependency in Claude Code may remain at `2.1.0` even though newer versions exist. That is the expected result when one installed plugin requires exactly that version and no other plugin sets a range on the dependency. Auto-update keeps skipping later releases while the requiring plugin remains installed. A plugin author gets this hold by writing the range with an equals sign in `.claude-plugin/plugin.json`:

```json
{ "name": "secrets-vault", "version": "=2.1.0" }
```